Sharing a name with a listed example is no guarantee of sharing its classification. A team might call its product a travel search tool, yet give users abilities that the typical version lacks. Claude Platform's sample offerings describe typical versions only, each sorted with the test from "Promptable and non-promptable offerings". The team should therefore examine what its end customers (the people using the product) can do, and let that determine whether the offering is promptable or non-promptable.